A redacted advisor in Claude Managed Agents (beta) is an advisor model whose guidance the agent reads server-side but the client does not see. In place of text, the client receives `[{"type": "redacted"}]` as the content of the message that delivers the advice. Claude Opus 5.6 (`claude-opus-5-6`), the default advisor choice, belongs to this group, so picking the default means the advice is hidden from client code while the agent still uses it.